Anyone can read Google's OpenID Connect (OIDC) discovery document, and that fact decides how Google gets registered with Anthropic. For Google Cloud workloads calling the Claude API through Workload Identity Federation, the federation issuer points `issuer_url` at `https://accounts.google.com` and selects discovery mode through `"jwks": { "type": "discovery" }`. The name `gcp` below comes from the example configuration.

```json
{
  "name": "gcp",
  "issuer_url": "https://accounts.google.com",
  "jwks": { "type": "discovery" }
}
```